After each deployment, Amara's MCP server is hit by all of its clients in the same instant. Some of those clients also start over with `"cursor": null` and lose their place.

Reconnection in the MCP Events extension (SEP-3415, created 2026-10-05) handles both. When the connection drops on HTTP, or the server stops sending on stdio, the client sends a new `events/stream` request with the same subscription and its last known cursor, the opaque position it saved:

```json
{
  "jsonrpc": "2.0",
  "method": "events/stream",
  "id": 2,
  "params": {
    "name": "email.received",
    "arguments": { "from": "*@anthropic.com", "redact_pii": true },
    "cursor": "historyId_99850"
  }
}
```

Before sending it, clients SHOULD wait a random jitter, meaning a randomly chosen delay, so that a server restart does not bring everyone back simultaneously. Event types without replay support have a `null` cursor, which leaves no position to resume from.